# Decision guide: log files, DevTools, or Inspector for MCP debugging with Claude Desktop

Three tools cover different questions when a Model Context Protocol (MCP) server misbehaves in Claude Desktop.

| What you want to see or do | Tool |
|---|---|
| Server connection events or configuration issues | Claude Desktop's MCP log files |
| Runtime errors or message exchanges | Claude Desktop's MCP log files |
| Client-side errors | Chrome DevTools, Console panel |
| Message payloads or connection timing | Chrome DevTools, Network panel |
| Quick iteration while developing the server | MCP Inspector, the interactive testing UI |

**If the table points to DevTools,** some setup comes first. Chrome's developer tools become available inside Claude Desktop through a `developer_settings.json` file that contains `allowDevTools` set to true. Windows users create it in PowerShell:

```powershell
'{"allowDevTools": true}' | Set-Content "$env:AppData\Claude\developer_settings.json"
```

The macOS equivalent is:

```bash
echo '{"allowDevTools": true}' > ~/Library/Application\ Support/Claude/developer_settings.json
```

After that, `Ctrl+Alt+I` opens DevTools on Windows and `Command-Option-I` opens it on macOS. You get a pair of DevTools windows: one for the app title bar window and one for the main content window.

**If the table points to the Inspector,** the advantage is speed. Testing a server code change in Claude Desktop requires fully quitting and reopening the app, because a closed window is not a restart.